Ten small bugs are waiting in Rafael's freelance backlog. He plans to give each one to its own unattended Claude Code session before lunch, assuming that work running out of sight costs less of his subscription than a conversation he watches.

Agent view, opened with `claude agents`, suits the plan: it dispatches independent tasks as background sessions and shows on one screen which are working, which need input, and which are done. His assumption about cost is wrong, though. Rate limits apply, and background sessions consume subscription usage the same as interactive sessions. Running ten agents in parallel uses quota roughly ten times as fast as running one.

Rafael can still dispatch all ten, or start with the most urgent few to spend his quota more slowly. This is one of the limitations of agent view, which is in research preview.